**Hi! Last quarter I logged token counts for all our classification prompts on Claude Haiku 4.5 and built limits and a budget from them. Am I fine reusing that work on Claude Haiku 5.5?**

Those logged counts don't transfer. Claude Haiku 5.5 has a newer tokenizer than Claude Haiku 4.5, so the same text counts as roughly 30 percent more tokens, and the precise amount varies with the content. Three things need attention: recount each prompt, revisit your `max_tokens` values (the limit on output tokens), and redo the cost estimates. Existing `max_tokens` values remain valid on Claude Haiku 5.5, but thinking tokens count toward them, so a small limit can stop a response after a `thinking` block and before any text.